**All my async calls are finished. Can I drop the wait tool now?**

I figured the wait tool only matters while something is running, so I want to trim it from `tools` once every job has reported back. This is the Claude Messages API with async tools.

Leave it in. The requirement follows the conversation history, whatever is or isn't running at the moment. If a request's `messages` contain a running result (a `tool_result` with `status: "running"`) or a late result (a further `tool_result` sent afterward for the same call), the request must have the wait tool entry, whose `type` is `wait_20261101` and whose `name` is `wait`. That holds even after every call has ended. On Claude Opus 4.8 and newer models, which support async tools, keep the entry on every request that sends `tools`.